The session's page in the console of a self-hosted Claude Managed Agents server, the server's browser interface, updates as the agent works. It also tells you when your input is needed. A tool call that is waiting for you shows **Approve** and **Deny** on its card, and for as long as that call waits, the badge on the session says **Idle**.